**When an Enterprise organization can't accept your personal data**

Dana, an operations coordinator, wants her chats from a personal Claude Max account to appear in her employer's Claude Enterprise workspace. She can't find a way to bring them over, so she asks her admin to do the move for her. The admin mentions that the organization has customer-managed encryption keys (CMEK) turned on.

That setting explains the block. Claude Enterprise organizations that have turned on HIPAA readiness or CMEK can't receive data from a personal Claude account. The rule holds no matter who begins the move, so having the admin start it changes nothing for Dana.

If she wants a copy of her work, she can export her data from the personal account first. The export has a gap she should plan for: it doesn't include the original files she uploaded.